**Ownership verification for remote servers in the MCP Registry**

Ownership verification in the MCP Registry (currently in preview) checks one thing when a remote Model Context Protocol server is published: that the publisher controls the namespace in the server `name`. The check uses the publisher's authentication method. It does not confirm that the publisher controls the remote URL, and that limit holds whichever authentication method is used.